Managed Agents, in beta on the Claude API and Claude Platform on AWS, signals a refusal by ending the turn and emitting `session.status_idle` as the session goes idle. The turn is refused when `stop_reason.type` equals `"refusal"` or when `stop_details.type` does. Neither field suffices alone. A refused turn can report `"end_turn"` in `stop_reason.type`, and its `stop_details` can be `null`, so client code reads both.